Sofia coordinates a customer support department on a Claude for Work plan (Team or Enterprise). She wants forty agents to ask questions against the team's playbook in a shared Claude project, while only two senior colleagues keep the playbook up to date.

Project permission levels let her separate these groups. Members with "Can view" can view project contents, access the knowledge and chat, but they cannot make changes; it amounts to read-only access with discussion rights. That suits the forty agents. Members with "Can edit" can modify the project instructions, update the knowledge, manage members and actively contribute, which suits the two senior colleagues. Sofia should note that "Can edit" covers more than documents: it also includes managing members and changing the instructions that apply to every chat in the project. A third level, the project creator, controls everything.